**Where to attach the boundary when Claude acts as itself**

Kwame, a security engineer at a media company, has written a Google Cloud policy listing the folders Claude may reach. His team gave roles directly to Claude's Slack channels and never created a separate account, so he isn't sure what to attach the policy to.

What he wrote is a Principal Access Boundary policy, and it takes effect once bound to the principal set that holds the identity Claude acts as. His Claude Tag Google Cloud identity connection has no service account, so Claude acts as the federated identity admitted by the workload identity pool. In that form, bind the policy to the workload identity pool's principal set, which holds all identities in the pool.

Binding requires `roles/iam.principalAccessBoundaryUser` on the organization plus a role for the principal set. The policy blocks only the permissions Google Cloud lists for its enforcement version.